**Q: I'm new to plan mode. Someone told me Claude has its own folder for plans. Where is it, and what kind of files are in there?**

The folder is `~/.claude/plans`, in your home directory. The Claude Cookbook chief of staff notebook (September 2025) calls it Claude's internal plan directory and searches it for Markdown files matching `*.md`. Plan mode, set in the Claude Agent SDK with `permission_mode="plan"`, has the agent outline steps without executing them, and this directory is one place where the plan may end up. The notebook's Python helper resolves the path and pattern like this:

```python
import glob as glob_module
import os

claude_plans_dir = os.path.expanduser("~/.claude/plans")
plan_files = glob_module.glob(os.path.join(claude_plans_dir, "*.md"))
```

The directory may be absent, so the helper checks that it exists. The notebook also has helpers for message text and Write tool calls.